Samir leads a small infrastructure team. A colleague new to Claude Code opens a session in VS Code and is surprised that Claude gets on with its work without stopping for approval at each step. He asks Samir whether something is misconfigured.

Nothing is wrong. Permissions are the rules for which actions Claude can take without asking, and new terminal and VS Code sessions start in auto mode by default. In auto mode Claude works without routine prompts, while a classifier checks actions such as shell commands and network requests.

Manual mode is the alternative for someone who wants to be asked: there Claude requests approval before most actions that edit files, run commands or reach the network. Shift+Tab cycles between permission modes, and Samir can adjust permissions per project with `/permissions` or in settings.